An IT administrator gets a request from staff who want Claude Code to script its tool calls. Their traffic goes through a gateway, and she needs to know whether the setup qualifies.

It does not. Code Mode, the experimental Claude Code opt-in in which Claude writes JavaScript to call tools, isn't available through gateways. It is also unavailable for organizations that use the HIPAA configuration or zero data retention.

As announced on November 12, 2026, Code Mode works in interactive terminal sessions with a Claude subscription or Claude Console account. The supported models are Claude Opus 5.5, Claude Sonnet 5.5, Claude Haiku 5.5, and Claude Fable 5.2. A December 10 update added cloud providers on version 2.1.331 or later. The administrator can check session type, account, model, and organization settings against these conditions; the Code Mode docs list other requirements.